In its zero data retention (ZDR) entry, the Claude memory tool is described as "Client-side memory storage where you control data retention." Client-side means that Claude issues requests for file operations and the developer's application executes them against its own infrastructure, so the developer decides where memory files live and when they are removed. The ZDR status that accompanies this description is eligible, with restrictions that apply to Covered Models.